**When is an MCP tunnel ready for use, and where can I use it from?**

An MCP tunnel on Claude Platform (research preview) is active once two conditions hold: it has an active CA certificate, and your tunnel stack is connected. The tunnel stack is the pair of components in your network, cloudflared and Anthropic's proxy. From that point, the private Model Context Protocol (MCP) servers behind the proxy, called upstream MCP servers, are reachable from Claude Managed Agents and from the Messages API. One place is excluded: tunnels created through the Claude Console are not available as connectors in claude.ai. Reaching those servers from claude.ai takes a separate MCP tunnel in Claude Enterprise, which has its own network requirements and security model.